**Weather service returned HTTP 500. Skip the result, or tell Claude?**

*First project on the Claude API, using `claude-opus-5-6`. I have no data to return, so I was going to send nothing for that call.*

Tell Claude. Every `tool_use` block needs a `tool_result`, even when the tool failed. For an execution error such as a network failure, put the error message in `content` and add `"is_error": true`, all inside a user message:

```json
{
  "role": "user",
  "content": [
    {
      "type": "tool_result",
      "tool_use_id": "toolu_01A09q90qw90lq917835lq9",
      "content": "ConnectionError: the weather service API is not available (HTTP 500)",
      "is_error": true
    }
  ]
}
```

From there Claude can call the tool again or explain to the user that the weather service is unavailable. Limit the retries in your loop.